A wind-farm maintenance contractor keeps its cloud setup in version control, and its developer wants Claude's Slack configuration to go through the same pull requests and reviews. Today that configuration exists only as choices someone clicked through by hand.

Claude Tag can be managed as Terraform configuration with the `anthropics/anthropic` provider. Its Claude Tag resources cover a Slack channel's setup, settings and removal, a Slack workspace's settings, and the attachment of a Bundle to either one. The Terraform Registry lists the arguments and attributes of each resource.

Eligibility comes first. The Claude Tag API is in beta and is available to Claude Enterprise organizations only, so the contractor can take this route only if it has such an organization. A Claude Console organization is separate and doesn't count as one.